**Q: I have an eval suite ready. In what order should I test effort levels on Claude Fable 5.2?**

Run `high` first. It is the default on the Claude API, and Claude Fable 5.2 delivers most of its capability gain at that level, so it makes a sound baseline.

Next, try `medium`. The step between the two costs tokens and time, so adopt `medium` wherever your eval results hold. That can mean stepping down for some use cases and staying at `high` for others.

Test `xhigh` or `max` with modest expectations. Gains above `high` are uneven and depend on the task, so let your own measurements decide whether a move upward pays off.